Elena, a platform engineer, is writing a setup script for new laptops. She has been telling people to open Claude Code and step through menus to add and remove plugins, and she wants plain terminal commands instead.

Claude Code manages plugins from the shell without starting a session. `claude plugin install`, `enable`, `disable`, and `uninstall` run as ordinary terminal commands and change the same settings the `/plugin` panel does.

Each takes `--scope` to target one scope, such as project. The default differs by command when she omits the flag:

* `enable` and `disable` act on the most specific scope whose settings already list the plugin.
* `install` and `uninstall` act on user scope.

Because `uninstall` defaults to user scope, her script names the scope when removing a project's plugin:

```bash
claude plugin uninstall formatter@your-org --scope project
```